**Q: How many rows per time bucket in the Claude Enterprise cost report? My per-channel rows seem to be missing some channels.**

The `results` list of a bucket from `GET /v1/organizations/analytics/cost_report` takes one of three shapes. It is empty when the bucket has no data. It holds a single combined row when you omit `group_by[]`. It holds one row per group when you group by a dimension such as `slack_channel_id`.

Grouped buckets report only their top 100 groups. A group beyond that cap has no row in that bucket, and no remainder row collects the rest, so the rows are not exhaustive when a dimension has more than 100 distinct values. This legacy endpoint serves Claude Enterprise organizations with a `read:analytics` key; new integrations should use `GET /v1/organizations/analytics/cost`.